**Design note: what a ticket-triage service assumes about structured outputs on Claude Opus 5.5**

The service classifies support tickets and calls internal tools. It relies on structured outputs in both forms: JSON outputs for the classification, and strict tool use (`strict: true` on a tool) for tool inputs. Claude Opus 5.5 follows the rules for earlier models, a group made up of Claude Mythos Preview and all models versioned 5.5 or lower. Responses, schema rules, complexity limits and schema caching work differently for that group than for later models.

**Platform.** The feature's status doesn't narrow the hosting choice. It is stable on Microsoft Foundry, Claude Platform on AWS, the Claude API, Amazon Bedrock including bedrock-runtime, and both the Google managed and Anthropic managed versions of Claude Models on Google Cloud.

**What is stored.** Eligibility for zero data retention (ZDR) is qualified, and restrictions apply to Covered Models. Prompts and Claude's outputs are not stored. The JSON schema alone is cached, for up to 24 hours since its last use. Strict tool use runs through the same grammar pipeline, so the same terms cover the schemas of strict tools.

**Streaming.** The interface shows results as they arrive. On Claude 5.5 and earlier, a structured output streams in smaller pieces than on later models, so the rendering code makes no assumption about piece size.

**Tool count.** The service defines 26 tools, and these models allow no more than 20 with `strict: true` in one request. Tools without the flag are outside that count. The design marks the 12 tools that change ticket data as strict and leaves the 14 lookup tools non-strict.